**Questions and answers: catching up on calls with Popcorn**

*Does the Popcorn plugin for Claude do anything about calls the user receives?*
Yes. Popcorn, a Claude marketplace plugin, gives the user a Popcorn Assistant that makes calls for them, and its listing says this Assistant also screens spam and takes messages.

*What can a user ask Claude about those calls?*
The listing names three kinds of request: what a caller said, a detail found in a transcript, and the follow-ups from the week. One of its sample prompts is "Who called while I was on my flight, and what did they need?"

*How does that prompt differ from the listing's other examples?*
It looks back at calls that came in. The other three ask for outgoing calls: to Sky Tours in Rio, in Portuguese, to move a booking to Tuesday; to a camera shop in Tokyo, when it opens, to check whether a lens is in stock; and to three restaurants to find a table for six on Friday.

*Which tools support reviewing calls?*
Several list calls or follow-ups: `list_calls`, `list_agent_calls`, `list_missed_calls`, `list_screened_calls` and `list_follow_ups`. The others in this group are `search_calls`, `get_call_details`, `get_transcript` and `mark_call_read`.

*Are there tools for managing the Assistant itself?*
Popcorn includes `pause_assistant` and `resume_assistant`, along with `get_assistant_status` and `get_assistant_stats`. For the account, it has `get_data_usage` and `list_numbers`.